A QA tester has ten minutes before a demo to judge whether the Zoom meeting feature in her team's Mac app basically works. She needs a few fast tests instead of a full test plan.

The Meeting SDK macOS runbook in the Zoom plugin, a partner-built Claude plugin in `anthropics/knowledge-work-plugins`, lists three quick probes for a Zoom Meeting SDK integration. First, SDK initialization and authentication succeed before any attempt to join or start a meeting. Second, the join/start flow completes once on the target platform without stale state. Third, the core media controls, which are audio, video and share, respond to the expected events.

She confirms that init and auth succeed first, goes through one join on the target Mac, and then tries audio, video and sharing in turn.